A spreadsheet-analysis product has an agent with a deliberately chosen effort level. To compare models, an engineer swaps in `claude-sonnet-5-6` for one run and assumes the effort setting came along. It did not.

In Claude Managed Agents (beta), `effort` lives inside the agent's `model` object, and a `model` override in an `agent_with_overrides` object (which changes configuration for one session) replaces that whole object. With only an `id`, the session runs at the default effort level of `claude-sonnet-5-6`:

```python
session = client.beta.sessions.create(
    agent={
        "type": "agent_with_overrides",
        "id": agent.id,
        "model": {"id": "claude-sonnet-5-6"},
    },
    environment_id=environment.id,
)
```

To run at a specific level, the engineer sets `effort` inside that `model` object in the Python call, alongside `id`. The level has to be one the chosen model supports, since an unsupported level returns a 400 error.